**Using example-plugin**

The example-plugin in Anthropic's claude-plugins-official repository has three example components, and they start in two different ways. Its example slash command is run by the user in Claude Code:

```
/example-command [args]
```

The other two, the example skill and the example MCP (Model Context Protocol) server, activate based on task context.